**`"omitted"` is the wrong display for a silence counter**

`display: "omitted"` is a thinking setting on the Claude API under which each `thinking` block comes back empty. That breaks code that counts an agent's silent steps, the tool-calling steps that show the user nothing, because the count would come out wrong. Such code should request `"updates"` instead (beta `thinking-display-updates-2026-08-18`), where a `thinking` block holding text is a progress update. In Python:

```python
thinking={"type": "adaptive", "display": "updates"}
```